**Q: I keep seeing agents that run in the background and act on their own, and the idea doesn't seem new to me. Why are they coming back now?**

Anthropic's guide "Building always-on agents," dated November 13, 2026, attributed the resurgence largely to recent model advancements that made these agents more practical to run. It gave two reasons. First, it said the latest models had better judgment: they were more reliable at understanding user intent and at knowing when to check in. Second, it said intelligence was becoming cheaper, with long-horizon tasks benefiting the most. As an example, the guide reported that Opus 5.5 cost 78% less per solved task than Opus 5 on one long-horizon coding benchmark.